**Q: I assumed deleting a workspace from a telemetry destination always turns off its export. I removed one, and now its spans are arriving at the destination. Is that a bug?**

It's expected behavior if the destination has an `exclude` workspace list. That list names the workspaces whose spans are kept away from the destination, so removing a workspace from it lifts the exclusion and its spans start going there.

The Claude API's beta Remove a Telemetry Destination Workspace endpoint, `DELETE /v1/organizations/telemetry_destinations/{destination_id}/workspaces/{workspace_id}`, edits the list, and the list type decides the result. Removal stops a workspace's spans only under `include`. Under `exclude`, removal begins the export.